To see how clicks on a short link change over time, or how they split by country, by device or by referrer, a user can have Claude read the numbers directly. Raw exports are also on offer for anyone who wants the click data itself. These views are what the connector from Linkly, the link-management and analytics platform, provides as its click analytics.